**File processing library list for code execution**

The file processing group in the Claude API code execution tool's container has fifteen Python libraries: pyarrow, openpyxl, xlsxwriter, xlrd, pillow, python-pptx, python-docx, pypdf, pdfplumber, pypdfium2, pdf2image, pdfkit, tabula-py, reportlab[pycairo] and Img2pdf. They are installed before any code runs. Claude cannot add other packages during a request, because the container is cut off from the internet.